**My Claude Managed Agent builds a report during its session, and I'd love to get that file back into my Node app afterwards. Is that even possible, and where should the agent save it?**

Yes. Have the agent write the report to `/mnt/session/outputs/`. Files written there during a session can be listed and downloaded afterwards through the Files API, which the TypeScript SDK exposes in beta as `client.beta.files`.

Retrieval takes two steps. First, `client.beta.files.list` gives you the session's files when you pass the session ID as `scope_id`:

```typescript
const files = await client.beta.files.list({
  scope_id: session.id,
  betas: ["managed-agents-2026-04-01"],
});
```

Second, `client.beta.files.download(f.id)` fetches the contents of each entry `f` in `files.data` whose `downloadable` field is true.